**What can I group Claude token usage by, and how many at once?**

The `group_by[]` parameter on the beta Claude API endpoint `GET /v1/organizations/analytics/usage` takes at most 5 dimensions per request. The accepted values are `actor`, `actor_type`, `agent_id`, `api_key_id`, `claude_project_id`, `claude_tag_category`, `claude_tag_user_id`, `context_window`, `deployment_id`, `environment_id`, `inference_geo`, `model`, `organization_id`, `product`, `rbac_group_id`, `service_tier`, `session_id`, `slack_channel_id`, `speed`, `user_profile_id` and `workspace_id`.

To see usage per product, model and service tier, for instance, repeat the parameter:

```
GET /v1/organizations/analytics/usage?starting_at=2026-03-01T00:00:00Z&group_by[]=product&group_by[]=model&group_by[]=service_tier
```

You get one row for each combination of those values that had usage in the range. Tags such as `tags.claude_project[cost_code]` can also go in `group_by[]` and don't count toward the 5 dimensions.